**I thought MCP servers could only hand Claude tools that return plain text. Can mine send back a picture, or offer a binary file as a resource?**

Both are supported, and tools aren't the only thing available. An MCP (Model Context Protocol) server can expose three kinds of things to Claude: tools, prompts, and resources. For tool results, Claude accepts text and image-based content, so a tool can return a picture. For resources, Claude accepts text and binary content. One limit to note on resources: Claude doesn't yet support resource subscriptions, so you can expose resources but shouldn't build a feature that depends on subscribing to them.